**Picking the lowest web fetch version for a feature**

*There are four dated `web_fetch_*` types on the Claude API. Which one unlocks what?*

Each later version is the minimum for one capability:

- `web_fetch_20250910` offers basic fetch.
- `web_fetch_20260209` or later is required for dynamic filtering, where Claude runs code to trim fetched content before it enters context.
- `web_fetch_20260309` or later is required for the optional `use_cache` parameter.
- `web_fetch_20260318` or later is required for the optional `response_inclusion` parameter.

The newest, `web_fetch_20260318`, therefore meets all three minimums. Dynamic filtering also depends on the model: it works with Claude 4.6 and later models and Claude Mythos Preview. On Microsoft Foundry, deployments hosted on Azure support only `web_fetch_20250910`, while deployments hosted on Anthropic support every version.